"Cloud scheduled task" is the wording Claude Code adopted in version 2.1.332 in three places: the `/schedule` command, permission prompts, and the cloud offer made by `/loop`. It replaces the terms "routine" and "cloud schedule" there. Despite the change in wording, the `/routines` command continues to work in that release.